### Where does the profile name go?

*"Total beginner with the `ant` CLI for Claude. My guess was `ant profile set other-ws workspace_id ...`, with the profile name first. Is that the order?"*

The profile name isn't one of the positional arguments. After `ant profile set` come two plain words, the key and then its value, and the profile you're editing is chosen with the `--profile` flag:

```bash
ant profile set workspace_id wrkspc_01... --profile other-ws
```

Here `workspace_id` is the key, `wrkspc_01...` is the value, and `other-ws` is the target profile. This command touches the profile's config and nothing more. Any credentials `other-ws` was already issued stay bound to their original workspace until you sign in again under it with `ant auth login`.